**Q: Two PDFs. I need all of the first and only a few pages of the second in one file. Can pdf-lib handle that?**

It can, through `copyPages`. Create an empty document, load each input, copy the pages you want, add every copied page, and save. This follows the merge example in Anthropic's PDF skill reference (anthropics/skills), with `PDFDocument` imported from `pdf-lib` and `fs` from `fs`:

```javascript
const mergedPdf = await PDFDocument.create();
const pdf1 = await PDFDocument.load(fs.readFileSync('doc1.pdf'));
const pdf2 = await PDFDocument.load(fs.readFileSync('doc2.pdf'));

const pdf1Pages = await mergedPdf.copyPages(pdf1, pdf1.getPageIndices());
pdf1Pages.forEach(page => mergedPdf.addPage(page));

const pdf2Pages = await mergedPdf.copyPages(pdf2, [0, 2, 4]);
pdf2Pages.forEach(page => mergedPdf.addPage(page));

fs.writeFileSync('merged.pdf', await mergedPdf.save());
```

Passing `pdf1.getPageIndices()` copies every page, while the array `[0, 2, 4]` copies only the pages at those indices.